**Q: Our small litigation group juggles a lot of open files. I assume Claude's matter view only lists them and doesn't warn about deadlines. Correct?**

That's mistaken. The open-matters artifact described on Anthropic's Claude for legal teams page does flag dates. It is one of the legal artifacts, the ready-to-use tools Anthropic offers for legal work. You supply two inputs: your matter list and recent activity. Claude then sorts every matter by stage and names the next step for each one. It also flags three kinds of time-sensitive items: hearings, limitation dates, and offers that are about to run out.